The `cold-start-interview` skill of the Commercial Counsel plugin (`commercial-legal` in Anthropic's anthropics/claude-for-legal repository) tells Claude to explain how to connect any connector that shows as not connected. Its example uses Box, a document storage service. In Claude Cowork the path is Settings → Connectors → Add → Box → sign in. In Claude Code the user adds the Box MCP (Model Context Protocol) connector to their config or does it via `/mcp`. The example also notes that the plugin works without Box, with the user pasting documents, while connecting it makes document pulls automatic.